A developer on a language-tutoring app notices that a bucket in the company's cloud account keeps receiving Claude traffic records. She plans to point an analytics job at it to chart common student mistakes, instead of writing her own conversation logging.

That plan won't work, because the bucket belongs to an Enterprise Frontier Safeguards (EFS) setup. EFS is the beta Zero Data Retention offering for eligible organizations that use Claude's most capable models, and what it writes to the bucket is Sealed Safety Data. Three things make up that data: prompts, responses and model reasoning. All of it is encrypted in Anthropic's format.

Owning the bucket determines where the data lives, but it doesn't grant the ability to open it. Her team can't read Sealed Safety Data even in its own bucket, so the analytics job needs a different source of conversation text.